`creator_subject` puts the single sign-on subject of a session's creator into a model call's header on a self-hosted Claude Managed Agents server, and `creator_issuer` puts in the `issuer_url` of that creator's identity provider. For the server API key, they hold `server` and `cma`. Both are `inference.headers` sources, written as `{ from: creator_subject }` and `{ from: creator_issuer }`. Use them to meter at your own model gateway, never to grant access. Calls to an inference provider's own hostname omit them. Because a subject can be an email address, have the gateway strip both headers before forwarding.